**Mock interview: message threads on the Claude API**

**Interviewer:** An agent makes many Claude API calls over one growing history with large tool results. Prompt caching is working, yet late calls still start slowly. What might be left?

**Candidate:** The upload. Caching spares the model from re-reading the prefix, meaning the unchanged start of the prompt. It does not change what travels over the network. With no message thread, every call sends the entire conversation, and the API handles the lot again before the model starts.

**Interviewer:** What does a message thread change?

**Candidate:** After a conversation's first call, each call carries only its new messages. So caching removes repeated processing by the model, and the thread removes repeated sending by the client. The thread caches nothing, so I would keep caching on in both versions when measuring.

**Interviewer:** How would you switch it on?

**Candidate:** Through the `thread` field, following the documented request shapes. I wouldn't guess at its contents. I would also inspect a request as sent, since an SDK helper or tool runner can add `thread` itself.

**Interviewer:** What would you check first?

**Candidate:** A thread holds some request fields fixed and leaves some features unsupported, so I would compare those rules with everything the agent does. Threads have their own errors, which the code has to handle, and there is an SDK helper to consider. Retention also needs a decision: whoever owns the application should read the thread's retention terms and accept them before we adopt it.

**Interviewer:** Where would it not help?

**Candidate:** A one-call task, a wait measured on the first call, or code that rebuilds history.